The risk register format in the risk-assessment skill of Anthropic's Operations plugin records seven fields for each risk:

- **Description**: what could happen
- **Likelihood**: High / Medium / Low
- **Impact**: High / Medium / Low
- **Risk Level**: Critical / High / Medium / Low
- **Mitigation**: what is being done to reduce likelihood or impact
- **Owner**: who is responsible for managing the risk
- **Status**: Open / Mitigated / Accepted / Closed

A risk register is the list of risks documented this way.